# Troubleshooting: The Report from a Managed Agents Session Is Missing

**Symptom.** A Claude Managed Agents session (a running agent inside a container environment) was asked for `report.html`, and your Python application cannot find it.

**Check where the agent wrote the file.** Only files under `/mnt/session/outputs/` are persisted, and the Files API surfaces them with `scope_id=<session_id>`. A file saved anywhere else in the container is not persisted. Name the outputs directory in the system prompt.

**Check the beta header.** The Files API is its own beta feature, so a listing that uses `scope_id` must also carry the Managed Agents beta header:

```python
outputs = client.beta.files.list(scope_id=session.id, betas=["managed-agents-2026-04-01"])
for f in outputs.data:
    print(f.filename, f.size_bytes)
```

The list also includes a mounted input CSV, so select the report by filename.

**Check how the run ended.** Wait for `session.status_idle` before listing files, and treat `session.status_terminated` as an error, because the session ended before going idle.

```python
for ev in client.beta.sessions.events.stream(session.id):
    if ev.type == "agent.message":
        for block in ev.content:
            if block.type == "text":
                print(block.text)
    elif ev.type in ("agent.tool_use", "agent.mcp_tool_use"):
        print(f" [{ev.name}]")
    elif ev.type == "session.status_idle":
        break
    elif ev.type == "session.status_terminated":
        raise RuntimeError("Session terminated before going idle.")
```

The loop prints the agent's text and the name of each tool it calls.

**Inspect the trace.** The Console's Sessions view displays every event, tool call, and token count live. To see what one session did, open `https://platform.claude.com/sessions/{session_id}`.